Klue's MCP (Model Context Protocol) connector for Claude serves sellers, according to the Klue listing in the Claude marketplace. The listing says sellers get real-time, cited answers on three subjects: positioning, objections, and what to do next. It ties these answers to the seller's specific deals that are in flight, meaning deals still underway.